# Managing Claude Code spend on Claude for Teams and Enterprise plans

Organizations on a Claude for Teams or Enterprise plan administer Claude Code spend on claude.ai. The tools there answer four separate questions.

**How much is being spent?** The spend report in org analytics gives estimated spend broken down by user and by model. It refreshes daily and can be exported as CSV. Its scope depends on the plan. For Team plans and for seat-based Enterprise plans, the ones with Standard and Premium seats, the report covers usage-credit spend, and it doesn't appear until an Owner has turned on usage credits. Usage credits are what let members keep working past a plan's usage limit. Eligible Enterprise plans have one more view: project tags let them track spend by cost code.

**Is the tool being adopted?** The analytics dashboard at claude.ai/analytics/claude-code reports daily active users, sessions, and contribution metrics. Contribution data can be downloaded as CSV.

**How is spend capped?** Spend limits live under **Organization settings > Usage**, at claude.ai/admin-settings/usage.

**How do per-user numbers get out of claude.ai?** The two plans differ here. Enterprise organizations can call the Enterprise Analytics API, which returns per-user usage and cost reports for Claude Code and other Claude surfaces. A Primary Owner has to turn the API on and create a key. Teams organizations export the spend report CSV instead, which itemizes token usage and estimated spend for each user and each model.